**The color token group with seven variants**

Three variants found among Claude's background, text, and border color tokens for MCP Apps (`tertiary`, `ghost`, and `disabled`) are absent from one group. That group offers only primary, secondary, inverse, info, danger, success, and warning. It is the ring group, whose names are `color-ring-primary`, `color-ring-secondary`, `color-ring-inverse`, `color-ring-info`, `color-ring-danger`, `color-ring-success`, and `color-ring-warning`. MCP Apps, the interactive interfaces that appear in Claude's conversations, receive them from the host client as CSS custom properties.